The hiring-screener skill in Anthropic's Small Business plugin recommends two follow-ups once a hire is settled. One is feeding the outcome back: noting which criteria in the hiring rubric actually predicted performance and which turned out not to matter, so the next hire's rubric improves. The other is collecting the new person's first-weeks questions into a running list for the owner. It reasons that each question they had to ask is a gap in the knowledge base, and that a new hire is the best auditor of SOPs (standard operating procedures) the company will ever have, though only for about a month.